**`session.ttl_hours` when the IdP can't issue refresh tokens**

`session.ttl_hours` is the session time-to-live (TTL), in hours, of a Claude apps gateway. It matters when the identity provider (IdP) can't issue refresh tokens, because Claude Code developers then re-run the browser login each time their session expires. Raising `session.ttl_hours` to `8` or `12` keeps that from happening every hour. The cost is that a disabled user keeps access until the longer TTL elapses.